**Fable, Mythos, matching version numbers. How do these two families relate?**

They come in pairs. Claude Mythos 5.2 is the same model as Claude Fable 5.2, with identical capabilities, limits, per-token pricing and API behavior. Claude Mythos 5.1 likewise matches Claude Fable 5.1, with one exception: the API enforces its history-editing check (the check on requests whose earlier turns were changed) by default on the Claude API, Vertex and Foundry.

What separates the families is who may call them. Both Claude Mythos 5.2 and Claude Mythos 5.1 are limited to verified organizations. For Claude Mythos 5.2, that access comes through Anthropic's verification programs, such as the Cyber Verification Program. An organization without that access should use `claude-fable-5-2`.